**The `container` parameter and its `skills` list**

`container` is the Messages API parameter that carries Skills, such as Claude's Excel skill, in the Claude Cookbook notebook "Claude Skills for financial applications" (October 15, 2025). Its value is a dict whose `skills` key holds a list, and every entry is a dict with `type`, `skill_id` and `version`. The notebook passes it to the Python SDK's beta method `client.beta.messages.create`. With the Excel skill, the argument reads:

```python
container={"skills": [{"type": "anthropic", "skill_id": "xlsx", "version": "latest"}]}
```